Noor, a staff engineer, sees that the team's pull request agent was stopped from running a force-push. She concludes that force-pushes are impossible for it and considers skipping the GitHub settings she had planned.

What she saw was one of two checks. In an Anthropic-hosted environment, when Claude runs a command in a PR Steward session that merges, turns on auto-merge, or force-pushes, both checks come before GitHub's branch rules. Permission rules deny the usual commands for these three actions. Commands that no rule matches are judged by the check in auto mode, the mode that the session is started in.

Neither check is a guarantee. The rules match the text of a command, and auto mode's check is a model's judgment, so a command written another way can get past both. Noor should keep her plan, because GitHub's branch rules are how teams control these requests.